Priya's team runs everything on Azure, and she wants to list their MCP server in the official MCP Registry (currently in preview) under the company's domain. She would like the signing key to live in Azure instead of in a file on her laptop.

The `mcp-publisher` CLI can use a key held in Azure Key Vault. Before logging in, she prepares that key with the Azure CLI: sign in, pick the subscription, create a resource group and a vault, then create an ECDSA P-384 signing key.

```bash
az login
az account set --subscription "${MY_SUBSCRIPTION}"
az group create --location westus --resource-group "${MY_RESOURCE_GROUP}"
az keyvault create --name "${MY_KEY_VAULT}" --location westus --resource-group "${MY_RESOURCE_GROUP}"
az keyvault key create --name "${MY_KEY_NAME}" --vault-name "${MY_KEY_VAULT}" --curve P-384
```

`MY_SUBSCRIPTION` holds a subscription name or ID. These five commands are identical for both domain-based methods: DNS authentication, which uses a TXT record, and HTTP authentication, which uses a file hosted on the domain.